Acting on a project, by editing its files and running its commands in pursuit of a set goal, is the behavior of an AI agent. People who know Claude.ai and wonder what sets Anthropic's coding tool apart can look to exactly this quality. The main thing separating the two is that Claude Code operates as an agent, doing the work itself instead of exchanging pasted code with you.